A privacy lawyer asking "does [regulation] affect us", requesting a "gap analysis for [state privacy law]" or wanting a "compliance check against [reg]" is making one of the requests listed as triggers for a skill in Anthropic's claude-for-legal repository. That skill is reg-gap-analysis, part of the privacy-legal plugin. To call it directly, the user types the slash command and supplies a regulation's name, for example `/privacy-legal:reg-gap-analysis "Colorado Privacy Act"`. The alternative is to enter `/privacy-legal:reg-gap-analysis` and paste the guidance or the regulatory text after it.